**How do I check on a running MCP task in the SEP-2322 persistent flow?**

Call `tasks/get` periodically with the task's ID. The persistent (Task-based) workflow example of MCP proposal SEP-2322 (Multi Round-Trip Requests, created 2026-02-03) uses this request:

```json
{
  "jsonrpc": "2.0",
  "id": 2,
  "method": "tasks/get",
  "params": { "taskId": "echo_dc792e24-01b5-4c0a-abcb-0559848ca3c5" }
}
```

The result reports `status`, for instance `input_required` when the server needs information or `completed` when the work is done. Alongside it come `taskId`, `statusMessage`, the `createdAt` and `lastUpdatedAt` timestamps, `ttl` and `pollInterval`. For requirements that changed after the SEP became Final, the current MCP specification is authoritative.